Real code shipped within an engineer's first week, and roughly four months in which the director did not think she had seen a commit made without Claude's help: these were results shared at Code w/ Claude SF 2026. Onboarding ramp time, meaning how soon an engineer, designer or product manager starts being effective, was much faster than a year before, and Claude assistance on commits was the default. The report came from Fiona Fung about the Claude Code team.